**Q: Why did Anthropic's detection lead think her team needed Claude at all?**

Jackie Bow, technical lead of Anthropic's Detection Platform Engineering team, pointed to human limits and to scale. "There's only so many alerts a human can look at in a day before they start to drop off in how detailed they're going into it," she said. Anthropic notes that as the company grows, so do its attack surface and the demands on the security team. Bow's conclusion was: "We can't scale to meet the needs of Anthropic without augmenting with something like Claude." She also said she feels it is "the golden age of the security engineer," because she can finally build the tools she always wished she had.